**Q: What token does an Android Meeting SDK app need in order to start a Zoom meeting as the host, and how is it obtained?**

It needs the host authorization token, which the Zoom plugin's Android Meeting SDK reference assigns to the environment variable `ZOOM_ZAK`. That plugin lives in the partner-built folder of Anthropic's knowledge-work-plugins repository on GitHub. The reference marks `ZOOM_ZAK` as required for "Host start", meaning the case where a meeting is started as host. You obtain it through the Zoom REST API token flow. It is separate from `ZOOM_ROLE`, the required signature role variable, which takes `1` for host and `0` for attendee.